Chronograph appears in the Claude marketplace as a connector, listed with the line "Interact with your Chronograph data directly in Claude." According to the listing, the connector is designed for private investment workflows. It gives programmatic access to portfolio analytics and reporting data, so a user can work with that Chronograph data from inside Claude.